**Section 8.3.6 of Anthropic's clinical trial protocol skill: reporting an SAE to the sponsor**

Section 8.3.6 of Anthropic's clinical trial protocol skill covers serious adverse event (SAE) reporting. It has the site phone or email the sponsor's safety contact within 24 hours of becoming aware that an event meets SAE criteria. That initial report may be preliminary if full information is not yet available. The complete SAE report form follows within 24-48 hours, updates are sent as new information arrives, and a final report is submitted when the SAE resolves or stabilizes.